A collaborative fiction site generates story passages through Claude Platform on AWS. Automated safety monitoring sometimes flags messages, and the moderation team wants an internal tool to look through them and reply.

The Safety Cases API serves this review work. Four IAM actions with the `aws-external-anthropic` prefix authorize its five routes:

| Action | Routes |
| --- | --- |
| `RevealAccountComplianceReviewCases` | `GET /v1/compliance/review/cases`, `GET /v1/compliance/review/cases/{id}` |
| `RevealAccountComplianceReviewNotices` | `GET /v1/compliance/review/notices` |
| `RevealAccountComplianceReviewItem` | `GET /v1/compliance/review/items/{id}` |
| `RespondToAccountComplianceReviewCase` | `POST /v1/compliance/review/cases/{id}/respond` |

A single action, `RevealAccountComplianceReviewCases`, covers both the case list and an individual case. Notices, items and responses each have their own action, so the tool's role needs the one matching every route that it calls. All four are account-scoped and take `Resource: "*"`.